# Decision Guide: Managing Zoom SDK Size on iOS

This decision guide draws on the SDK Size Optimization guide in the Zoom plugin for Claude, found in Anthropic's knowledge-work-plugins repository.

**If the app is distributed through the App Store,** rely on App Thinning, the recommended method for iOS. App Thinning is the App Store's automatic process of delivering only the architecture slice that each device needs. It takes no manual configuration. To confirm the result, open Xcode and go to Window → Organizer → Archives → App Thinning Report.

**If Bitcode comes up,** leave it out of the plan. The Zoom SDK does not support iOS Bitcode because of its internal dependencies. Apple no longer requires Bitcode (Xcode 15+).

**If the native SDK is still too large for the use case,** consider loading the Zoom Web SDK in a native WebView instead, pointed at a meeting page that you host:

```swift
let webView = WKWebView(frame: view.bounds)
webView.load(URLRequest(url: URL(string: "https://your-app.com/zoom-meeting")!))
```

An Android version of the app would do the same with `webView.loadUrl("https://your-app.com/zoom-meeting")`. Choose this path only after weighing three points. It adds no native SDK size to the app. It reduces access to native features. It also requires setting up the WebView and providing web hosting for the meeting page.